**Q: Does Claude Desktop ever clean up leftover folders from Cowork tasks that don't show up anywhere in the app?**

It can, under one condition. Claude Desktop v6.28899.2 (2026-11-19) changed third-party deployments so that, when both `chatSessionRetentionDays` and `coworkSessionRetentionDays` were set, the app could also delete folders left by chats and Cowork tasks it had no record of. Such folders can result, for example, from the app stopping in a task's first seconds.

A leftover folder was deleted once it had been unchanged for the longer of the two retention periods. If one key is 30 days and the other is 90, the folder goes after 90 days without a change.